When deciding what your staff should do inside a bucket that stores Claude safety data, start from no changes at all: existing objects stay as they are and no new files get added. A single exception exists for buckets where Safety Cases are delivered, and it covers your team's response files. This restriction applies to customer-owned storage under Anthropic's beta Enterprise Frontier Safeguards (EFS) offering, even though the bucket is in your own cloud account.